Curators at a museum use an agent to draft audio-tour scripts. Whenever one of them needs the collection database partway through a conversation, the developer publishes a fresh version of the agent and starts over.

Claude Managed Agents (beta, header `managed-agents-2026-04-01`) makes that step unnecessary. A session, the stateful resource that holds the conversation, has its own `agent.tools` and `agent.mcp_servers` fields, and a session update can change both without a new agent version. The developer updates the curator's session with the MCP server entry and the tool entry that refers to it.

Two conditions apply. The session must be `idle`, and it must have no open workflow run. Each array sent replaces the current one in full, so existing entries go in too. The change is session-local: this curator's session gets the database, while the saved agent remains exactly as it was.